# Comparing Pipeline Steps and Modular Functions in single-cell-rna-qc

Anthropic's single-cell-rna-qc skill (Bio-Research plugin, repository anthropics/knowledge-work-plugins) offers quality control (QC) both as one script, `qc_analysis.py`, and as separate functions in `qc_core.py` and `qc_plotting.py`. The table sets the script's four steps beside functions that do the same kind of work.

| Task | In `qc_analysis.py` | Modular functions |
|---|---|---|
| Metrics | Calculates count depth, gene detection, and mitochondrial, ribosomal and hemoglobin content | `calculate_qc_metrics(adata, mt_pattern, ribo_pattern, hb_pattern, inplace=True)` calculates metrics and annotates `adata` |
| Cells | Applies permissive MAD-based outlier filtering on counts, genes and MT% (mitochondrial percentage) | `detect_outliers_mad(adata, metric, n_mads, verbose=True)` returns a boolean mask, which `filter_cells(adata, mask, inplace=False)` applies |
| Genes | Removes genes detected in few cells | `filter_genes(adata, min_cells=20, min_counts=None, inplace=True)` |
| Plots | Draws before/after plots with threshold overlays | `plot_qc_distributions(adata, output_path, title)`, `plot_filtering_thresholds(adata, outlier_masks, thresholds, output_path)`, `plot_qc_after_filtering(adata, output_path)` |

The three plotting functions come from `qc_plotting.py` and produce, respectively, comprehensive QC plots, a view of the filtering thresholds, and post-filtering plots. Two more helpers live in `qc_core.py`: `apply_hard_threshold(adata, metric, threshold, operator='>', verbose=True)` returns a boolean mask from a hard cutoff, and `print_qc_summary(adata, label='')` prints summary statistics.

File naming differs between the routes. Each plotting function takes an `output_path` from the caller. The script names its own files and places them in `<input_basename>_qc_results/`, or in the directory passed to `--output-dir`. It writes three images (`qc_metrics_before_filtering.png`, `qc_filtering_thresholds.png` and `qc_metrics_after_filtering.png`) and two datasets: `<input_basename>_filtered.h5ad`, which is ready for downstream analysis, and `<input_basename>_with_qc.h5ad`, which keeps the original data along with QC annotations.